Before installing a Claude Code mod (a plugin of event handlers that runs with your permissions), you can find out whether it asks to read files or make network requests, and which events it reacts to. None of the mod's code has to run for this. The requests appear on a `calls:` line and the events on a `hooks:` line. Both lines come from a shell command pointed at a local copy of the plugin's files, such as a clone of its repository:

```bash
claude plugin validate ./some-mod
```